Reading `"2500"` as 2,500 dollars is a mistake in a Claude Managed Agents budget (beta): amounts are strings of cents, which makes it $25, and `"500"` is $5. Such a limit belongs on any session for a coordinator, the delegating agent, that can start dynamic workflow runs. In Python it is the `budget` argument of `client.beta.sessions.create()`:

```python
session = client.beta.sessions.create(
    agent=orchestrator.id,
    environment_id=env.id,
    async_tools={"type": "enabled"},
    budget={
        "type": "limit",
        "max_list_cost": {"amount": "2500", "currency": "USD"},
    },
)
```